**Sample servers in the MCP Inspector catalog**

The catalog is the file that holds the MCP Inspector's server list. On a first launch, the web client seeds it with three sample servers:

- a filesystem server scoped to `/tmp`
- the canonical "everything" reference server
- the MCP org's hosted example server, which uses Streamable HTTP, with OAuth via dynamic client registration

This applies to the web client only. The Inspector's CLI and TUI seed an empty catalog.